When a customer of the fictional Tamberwick Home wants to return or send back an item, or asks whether they can, the single-loop support agent needs two things: the return policy and the steps for starting a return. Anthropic's anthropics/single-agent-loop-kit repository on GitHub puts both into one skill, and the skill's description names those customer requests as the moment to load it. That skill is called `returns`, and it sits in the `single_loop/` version of the support desk example at `examples/support-desk/single_loop/skills/returns/SKILL.md`.